The `key` and `id` fields of a project tag key object serve different requests in the Claude Enterprise Admin API (project tags beta). `key` is the category's name, such as `cost_code`, and you send it when you set or remove a project's tags. `id`, such as `tkey_011CApj74oBi3YEPAowfXi4W`, is what you send when you add a value to the tag key's list.